**Q: Checking something about skill-creator: once the assertions are drafted, they get written to two places and not only `evals/evals.json`, correct?**

Correct. In the skill-creator skill from Anthropic's claude-plugins-official repository, Claude updates both `evals/evals.json` and the `eval_metadata.json` files, one of which exists for each test case. An assertion is a quantitative check on a run's output, and the metadata file's `assertions` field can be empty until they are drafted:

```json
{
  "eval_id": 0,
  "eval_name": "descriptive-name-here",
  "prompt": "The user's task prompt",
  "assertions": []
}
```

At the same point, Claude is told to explain to the user what the results viewer will show: the qualitative outputs of the runs and the quantitative benchmark.